Generic answers are what AIs tend to produce when they lack context about a scientist's work. The remedy is to tell the AI about the research, methods and goals, and to keep that context in place from one session to the next. Claude Academy's beta course AI Fluency for Scientists teaches this, and supplies five experiments to try, in "Give AI the context and goals it needs."